A game studio's build agent runs on Claude Managed Agents in a cloud environment. It uses a publishing CLI whose token comes from a vault `environment_variable` credential, which shows the shell an opaque placeholder and substitutes the real secret at egress. The CLI checks the token's format locally, rejects the placeholder, and exits.

This is one of four cases where the secret should stay host-side behind a custom tool:

- The agent runs in a self-hosted sandbox, where environment-variable credentials are not yet supported.
- The client rejects the placeholder through local format validation.
- The secret must never leave your infrastructure.
- The call needs host-side binaries.

The studio declares a custom tool on the agent. Its orchestrator, the process reading the session's SSE stream, runs the CLI with the real token when an allowed `agent.custom_tool_use` event arrives and returns the output as `user.custom_tool_result`.